# Decision guide: reply, stop, or delete in a Claude Tag thread

A Claude Tag session is the working session that Claude runs for a Slack thread. When one is running in a channel and something needs to change, the available actions have very different effects.

| Goal | Action | Effect on the session |
| :- | :- | :- |
| Add context or redirect the approach | Reply in the thread | Keeps running and absorbs the instruction |
| Take back something Claude already read | Say the change in a new reply | Claude responds to the correction |
| Halt Claude partway through a reply | Select **Stop** on the working indicator | Kept, along with the thread's context |
| End work in the thread | Delete the thread's first message | Closed and archived |

**Reply** when the work should continue differently. Any channel member can do this, including someone who did not start the task, and no new `@Claude` mention is needed. A reply is also the tool for corrections, since an edit reaches Claude only as a note and a deleted reply does not reach it at all.

**Stop** when Claude should halt but the thread should remain usable. Claude posts a line naming who stopped it. Mentioning `@Claude` in the thread resumes the work or gives it another instruction. The button exists in channel threads and not in DMs.

**Deleting the first message** closes the session whether or not replies exist, and continuing the task then requires a new thread. It does not undo anything: what Claude already pushed or posted persists. The archived transcript, deleted message included, stays with the channel's Claude data until that data is deleted.